**How does the quote-build skill pick past jobs to compare against, and what if we've never made anything like the part?**

In Anthropic's Claude for Manufacturing plugin, quote-build has Claude look first for prior jobs on the same part number, then for similar parts by material, process and size. For each comparable, Claude shows what made it comparable and also how the new job differs. The skill's illustration is the same part at half the quantity, with a different finish and eighteen months of material inflation. The estimator needs those differences to weigh the comparable at all. If nothing comparable exists, Claude is told to say so clearly and not to produce a confident number off nothing.